The owner of an online ceramics shop is preparing a quarterly review and wants to understand what sold, how checkout performed and what revenue came in. She also suspects that her purchase tracking may be set up incorrectly.

Both concerns belong to `ga4-ecommerce-reporting`, one of 12 skills in Google Analytics Skills – Automations.app, a plugin in the Claude marketplace. The skill analyzes purchases, checkout, products and revenue in Google Analytics 4 (GA4), and it does so using aggregate data.

It has three intended uses: ecommerce KPI (key performance indicator) reviews, reconciliation and instrumentation QA. Her quarterly review is the first kind. Her doubt about the tracking setup is the third, since instrumentation QA means checking how the measurement is implemented. If her figures need squaring later, the same skill covers reconciliation.